A recruiting tool pulls a candidate's current role and city from a résumé into a database row. Recruiters want to click each value and see the sentence it came from.

Citations in the Claude API supply those supporting passages, but they cannot be combined with structured outputs, the feature that enforces a JSON schema. The working approach is to enable citations on the `document` block, ask for one line per field, and parse the lines yourself. For a document reading "The grass is green. The sky is blue.", the prompt is:

```text
Extract these fields from the document: grass_color, sky_color.
Answer with one line per field in the form "field: value", and cite the document for each line. After the colon, write only the value, with no explanation or quotation.
```

The recruiting tool swaps in names such as `current_role` and `city`. Its code then splits the lines into fields and keeps each line's citations.